A data engineer has just added his team's bucket to his Claude Code settings. To find out whether the change took hold, he has been rerunning a long export job and waiting to see if the upload is blocked again.

A single command answers the question directly. After saving entries in `autoMode.environment`, the list of trusted repos, buckets, and domains used by the classifier that reviews tool calls in auto mode, he runs:

```bash
claude auto-mode config
```

He then confirms that the rules include his new entry. If it is absent, the file location is worth checking. The classifier reads `autoMode` from `~/.claude/settings.json`, from managed settings, and from inline JSON given through the `--settings` flag or the Agent SDK. It doesn't read the block from a project's `.claude/settings.json` or `.claude/settings.local.json`.